**I'm scoping a C# project around Claude Managed Agents. Is it generally available, and which client properties would we be coding against?**

Managed Agents is in beta, so plan for it as a beta feature. The official Anthropic C# SDK does support it, and it places the feature under the `Beta` property of the client. The entry points include these three:

- `client.Beta.Agents`
- `client.Beta.Sessions`
- `client.Beta.Environments`

Related namespaces sit alongside them, so these three are the places to start and aren't a complete inventory. In each name, `client` is an `AnthropicClient` from the `Anthropic` namespace, the same client type whose `client.Messages` path handles ordinary Messages API calls.